Questions about Zoom REST API base URLs, regional routing, REST design, time formats, ID vs UUID or the `me` keyword are answered in a guide named API Architecture. For Server-to-Server (S2S), User, PKCE and Device Code OAuth, the guide is Authentication Flows. Plan-based limits, retry patterns and request queuing appear in Rate Limiting Strategy. Together these are the three core concept guides of `build-zoom-rest-api-app`, a skill in the Zoom plugin for Claude, kept under `partner-built/` in the anthropics/knowledge-work-plugins repository.